**Who is cutting off our long streams, the proxy or Claude Code?**

*I'm curious about the mechanics. Our Claude apps gateway uses an upstream other than `provider: anthropic`, and long thinking ends with a roughly 12.5-minute request followed by `504` errors. I figured the proxy killed the stream.*

Claude Code ends the stream, and the proxy's timeout comes into play later. The long request is a stream that delivered its first response event, `message_start`, and then carried only keepalive pings while Claude was thinking. With default settings, Claude Code ends such a stream after about 12.5 minutes. It then re-sends the request without streaming and retries. When the reply to one of those requests is slow, it hits the proxy's timeout, which produces the `504` errors. Raising `CLAUDE_STREAM_IDLE_TIMEOUT_MS` in a gateway policy is the fix.